Interleaved thinking through Managed Agents is listed for the Claude API, Claude Platform on AWS and Claude Models on Google Cloud (Anthropic managed). On those platforms, Claude's reasoning between tool calls is always on in Managed Agents, for supported models such as Claude Opus 5.6. Amazon Bedrock and Amazon Bedrock (bedrock-runtime) list the feature only through the Messages API, where it is on by default as part of adaptive thinking.